**If I override a tool's name with an annotation, does the SDK still snake-case it?**

*Anthropic Java SDK, class-based tools on the beta Messages API. The automatic name for my `S3Upload` class is `s3upload`, which I find hard to read.*

It doesn't convert it. Annotate the tool class with `@JsonTypeName`, and the SDK takes the value exactly as you wrote it. The conversion from camel case to lowercase snake case applies to the default name, which comes from the simple name of the class.

```java
@JsonTypeName("s3_upload")
@JsonClassDescription("Upload a file to a bucket")
static class S3Upload {

    @JsonPropertyDescription("The path of the file to upload")
    public String path;
}
```

Claude's tool calls now carry `s3_upload`, so code that inspects `toolUseBlock.name()` should compare against that string.